An automation engineer supporting a nonprofit's accounting team is setting up close work to run in a managed-agent session. No copy of Excel will be open there, yet the accountants expect a spreadsheet at the end. He asks how a workbook can be produced under those conditions.

The Month End Closer plugin in the Claude marketplace includes the `xlsx-author` skill for this case. It produces a .xlsx file on disk instead of driving a live Excel workbook. The approach is headless, meaning the file is written without an open application to work through. The skill is meant for managed-agent sessions with no open Office app, which matches his setup, and its output is the .xlsx file the accountants need.